Hours into a run, an agent that debugs fluid-simulation code for a research lab keeps losing the thread. It must form a hypothesis, rerun experiments, and reason over many intermediate results. The developer started on Claude Opus 5.5, raised its effort level (the setting that trades cost against intelligence) above the default, and her evals still miss the bar.

This is the case for Claude Fable 5.2, the frontier model on Claude Platform. It is the choice for demanding reasoning and long-horizon agentic work, and also for any workload where evals on the newest Claude Opus model at higher effort still fall short. Her agent meets both descriptions.

One check comes first: Claude Fable 5.2 has data retention requirements, and she needs to review them before trying it. Then she reruns the same evals and compares score and cost per completed task.